**Does the model behind an ID without a date change?**

An app that names a Claude model by an ID with no date in it might seem exposed to a silent model swap. For the 4.6 generation and later, no such swap happens: the ID keeps referring to the same model. A Swift app that selects `.opus5_5` in the beta package `ClaudeForFoundationModels` is using `claude-opus-5-5`, and newer models come as new constants in package releases. Dateless IDs of these generations are pinned snapshots rather than evergreen pointers.